**"Unblocking Code Review with the Claude Agent SDK"**

"Unblocking Code Review with the Claude Agent SDK" is a notebook in the anthropics/claude-cookbooks repository, stored at `claude_agent_sdk/pr_review_crew/pr_review_crew.ipynb`. It accompanies the pr-review-crew quickstart from anthropics/claude-quickstarts, in which a crew of Claude agents reviews pull requests. The quickstart's README sums up the notebook's contents as "find, prove and fix on the demo pull request". That demo pull request adds a button to quote postage to a small shop, `tinyshop/`.